A maintainer of an issue-triage bot sends messages to a Claude session from TypeScript. He wants that step to show up in his traces under his own name for it, and to be closed out even when the send throws an error.

The pattern uses OpenTelemetry with the Anthropic TypeScript SDK. `trace.getTracer` returns a tracer named for the service. `startActiveSpan` opens a span, the record of one operation, and runs a callback inside it. The SDK call goes in a `try` block and `span.end()` goes in `finally`, so the span ends on success or failure.

```typescript
import { trace } from "@opentelemetry/api";

const tracer = trace.getTracer("my-service");

await tracer.startActiveSpan("summarize_issues", async (span) => {
  try {
    await client.beta.sessions.events.send(session.id, {
      events: [{ type: "user.message", content: [{ type: "text", text: "Summarize the open issues" }] }],
    });
  } finally {
    span.end();
  }
});
```

`client` is an `Anthropic` instance and `session` an existing session; the method lives in the SDK's `beta` namespace. With a context manager registered, the SDK span nests under `summarize_issues`.